**A before-and-after comparison with no "after"**

To justify a change, the engineer on a wedding-planning agent wants two numbers: input tokens with all tool definitions loaded, and input tokens with tool search loading rarely-used `defer_loading` tools on demand. His measuring script uses the Claude API's token-counting endpoint. It works for the first request and is refused on the second.

The script is not broken. The token-counting endpoint rejects server tools, so it cannot measure a request that uses tool search.

The workaround is to send the real request with output capped at the minimum:

```
max_tokens: 1
```

Then he reads the billed input from the response's usage meters: `input_tokens`, `cache_creation_input_tokens` and `cache_read_input_tokens`. This is a real model call. It is tiny but paid, so it should be approved like any other test that spends tokens.